`_make_api_request` is the reusable function for all API calls in the Python MCP Server Implementation Guide of Anthropic's mcp-builder skill. It illustrates the guide's advice to extract common functionality into reusable functions. The method defaults to "GET", the URL joins the constant `API_BASE_URL` with the endpoint, and the timeout is `30.0`. It calls `raise_for_status()` before returning the response's JSON.

```python
async def _make_api_request(endpoint: str, method: str = "GET", **kwargs) -> dict:
    '''Reusable function for all API calls.'''
    async with httpx.AsyncClient() as client:
        response = await client.request(
            method,
            f"{API_BASE_URL}/{endpoint}",
            timeout=30.0,
            **kwargs
        )
        response.raise_for_status()
        return response.json()
```